**Q: Which Claude model did Gumroad pick for coding, and what were the reasons?**

Gumroad, the e-commerce platform for digital creators, chose Claude 3.5 Sonnet. Anthropic's case study on the company gives three reasons: the model's speed, accuracy, and versatility in coding tasks. Founder and CEO Sahil Lavingia made a stronger claim in the case study, calling Claude 3.5 Sonnet "the only model fast and smart enough to assist in writing code more efficiently than a human engineer." He also said it had "virtually no hallucinations," meaning made-up output, which he considered important when writing code, and he called it "super fast." Those comparisons are Lavingia's own assessment at the time of the case study.